**`InputRequiredResult` in MCP**

`InputRequiredResult` is the reply that a Model Context Protocol (MCP) server sends in version `2026-07-28` when it requires client input to handle a request. Elicitation, in which the user is asked for input, is one such case, and uses `elicitation/create`. The exchange runs in this order:

1. The client sends a request.
2. The server replies with `InputRequiredResult`.
3. The client has the host ask the user, and the host returns the user's response.
4. The client sends the original request again, with the input.
5. The server returns its response.